**Getting a clickable link in front of blocked users**

Lucía, a finance operations lead, wrote three sentences and the address of a budget form into the text that her company's LLM gateway sends when a Claude Desktop user runs out of budget. Employees tell her that nothing happens when they click the address.

The **Billing issue** card, which Claude Desktop shows on an HTTP `402` from the gateway, displays `error.message` as plain text. URLs and email addresses in it aren't clickable. The message should be short and say who can raise the limit:

```json
{
  "type": "error",
  "error": {
    "type": "billing_error",
    "message": "You reached your monthly spend limit of $500. Ask your manager for an increase."
  }
}
```

For the form, she sets `linkUrl` on the `banner`, the notice across the top of the Claude Desktop window, which gives users a clickable HTTPS link.